# Annotated samples: reading the three cloud `inference:` blocks

The settings file of a self-hosted Claude Managed Agents server has an `inference:` block whose `provider` value picks the destination for model calls. The default, `anthropic`, uses the Claude API with `ANTHROPIC_API_KEY`, and `gateway` targets a model gateway that you run. The three cloud values are shown here with the optional `model_id_overrides` setting switched on; it maps a Claude API model ID to the name your cloud account uses, and both names must refer to the same model.

## `bedrock`: Amazon Bedrock

```yaml
inference:
  provider: bedrock
  region: us-east-1
  model_id_overrides:
    claude-opus-5-6: us.anthropic.claude-opus-5-6
```

No `model_id_prefix` appears, so the server's default prefix, `us.anthropic.`, is in effect. That prefix names a cross-region inference profile. Adding `model_id_prefix: global.anthropic.` would select another profile family.

## `vertex`: Claude Models on Google Cloud (Google managed)

```yaml
inference:
  provider: vertex
  region: us-east5
  project_id: my-project
  model_id_overrides:
    claude-haiku-4-5: claude-haiku-4-5@20251001
```

You can't omit `region` here. It accepts `global` or a location of Google Cloud's Agent Platform that offers your models. Calls are made in, and billed to, the project in `project_id`.

## `foundry`: Microsoft Foundry

```yaml
inference:
  provider: foundry
  foundry:
    resource: my-resource
  model_id_overrides:
    claude-opus-5-6: team-a-opus
```

Notice the indentation: `resource` sits inside a nested `foundry:` block, while `model_id_overrides` sits directly under `inference:`. The resource name is the leading part of the hostname `<resource>.services.ai.azure.com`. Foundry requests name a deployment, and the server sends the model ID as that name, so the override is what routes `claude-opus-5-6` to a deployment called `team-a-opus`.